# Office hours: three questions about leaving or reaching Claude Opus 5.6

The questions concern thinking blocks, the reasoning from earlier turns that an application sends back to Claude. A model that can't read a block gets the request without it, and no error is raised.

**We run Claude Opus 5. Which upgrades keep what it has worked out?**

Both newer Opus models do: Claude Opus 5.5 reads Opus 5's blocks, and Claude Opus 5.6 reads blocks from Opus 5 and Opus 5.5. Outside the Opus line, Claude Sonnet 5.6, Fable 5.2, Mythos 5.2, Fable 5.1, and Mythos 5.1 read both Opus 5 and Opus 5.5. Claude Sonnet 5.5 and Claude Haiku 5.5 read neither.

**After some turns on Opus 5.6, can another model pick up its reasoning?**

No other model can. Opus 5.5 and Opus 5 can't read Opus 5.6's blocks, and neither can Claude Fable 5.2 or Claude Mythos 5.2. Going from Opus 5.5 down to Opus 5 drops reasoning too. Keep the blocks in the history anyway, because Opus 5.6 reads them again when the conversation returns.

**Is Opus 5.6 at least a safe place to arrive from anywhere?**

It is from many models, but not from all. It reads Fable 5.2 and Mythos 5.2, and it is the only model other than Sonnet 5.6 itself that reads Sonnet 5.6's blocks. It can't read Fable 5.1, Mythos 5.1, Fable 5, or Mythos 5, so a conversation arriving from one of those continues without that model's reasoning.